The find-jobs skill, included in the Recruiter BFF job search plugin in the Claude marketplace, runs a job scan on demand. It scans against three things: the user's saved searches, their company job site searches, and their watchlist. The skill then filters the results against what the user wants and shows the matches.